**What are my options for reading the actual text of old memory revisions, and when does each fit?**

There are two in Claude Managed Agents memory stores (public beta), where each revision is an immutable memory version. `memory_versions.list` returns metadata only by default, and passing `view="full"` makes it include `content`, which fits reading through a run of versions. When you already hold one version's ID, retrieve that version and read `version.content`. In Python:

```python
for v in client.beta.memory_stores.memory_versions.list(
    store.id, memory_id=mem.id, view="full"
):
    print(v.content)

version = client.beta.memory_stores.memory_versions.retrieve(
    version_id, memory_store_id=store.id
)
print(version.content)
```

A version that has been redacted has had its `content` cleared.